Section 9.4.5, Baseline Descriptive Statistics, is the part of a protocol that Anthropic's clinical-trial-protocol skill (anthropics/healthcare repository) has Claude write as Table 1, "Baseline Characteristics by Treatment Arm." The skill's Step 4 operations reference gives the table three columns: Intervention Arm, Control Arm and Total. Its rows cover demographics (age, sex, race, ethnicity), disease characteristics (duration, stage or severity, baseline primary endpoint value), prior treatments, baseline efficacy measures and baseline laboratory values. Continuous variables appear as mean ± SD and median (range), and categorical variables appear as n (%).